Runs of `tool_use` blocks and runs of `tool_result` blocks each count as one position in the prompt caching lookback on the Claude API. The lookback is the backward search of at most 20 positions from a `cache_control` breakpoint. The rule applies to consecutive blocks of the same type. Its effect is that a turn containing many parallel tool calls does not, by itself, push the previous request's cache entry out of the window.